Before relying on any command in Anthropic's legal-clinic plugin, a law clinic student is meant to hear what it does, what it explicitly does not do, and what must be verified first. Claude is directed to give that three-part explanation for every one of the six commands students actually use, namely `/client-intake`, `/draft`, `/memo`, `/research-start`, `/status` and `/client-letter`. The direction comes from ramp, the plugin's onboarding skill in the anthropics/claude-for-legal repository.